Changes held until after an upgrade of self-hosted Claude Managed Agents, replacing exposed secrets for example, wait on the same signal that lets client messages resume. That signal comes from starting a session on the new release and seeing the agent run a command at your request. Without it, or if the release never starts, troubleshoot first. A rollback follows when the cause can't be fixed, and it might mean restoring the database backup, which loses everything written after that backup.